Access Transparency, which eligible Claude Platform customers can use, brings with it a transparency log (beta): a signed, append-only record of the organization's Access Transparency events. Anthropic maintains it once Access Transparency is enabled. You read it through the Compliance API, authenticating with the key and scope already used for the Activity Feed. The log comes into existence with the first Access Transparency event recorded for the organization after enablement. Before that event, all transparency log endpoints return `404`.